**First Claude request in PHP: what do the arguments look like?**

*I tried writing `max_tokens` out of snake_case habit and I'm not sure it's what the PHP library expects. Can someone show a minimal call?*

The Anthropic PHP SDK uses PHP named arguments in camelCase, so the output limit is spelled `maxTokens`. A minimal request to Claude Opus 5.6 goes through `$client->messages->create()`:

```php
use Anthropic\Client;

$client = new Client();

$message = $client->messages->create(
    model: 'claude-opus-5-6',
    maxTokens: 16000,
    messages: [
        ['role' => 'user', 'content' => 'What is the capital of France?'],
    ],
);
```

`model` selects the model, and `messages` is an array of associative arrays, each with a `role` and a `content` key. The reply comes back in `$message->content`.